An infrastructure administrator, Samuel, has had a bad month with a hosting supplier and a difficult customer. A call for the Model Context Protocol (MCP) project is coming up, and he is tempted to urge the other companies on it to stop dealing with both.

The MCP Antitrust Policy rules this out for Project Meetings, which include project-related or sponsored meetings, conference calls and other forums. Participants must not, in fact or appearance, discuss or exchange information on matters about actual or potential individual suppliers that might have the effect of excluding them from any market, or of influencing how firms conduct business with them. A parallel rule covers matters about actual or potential customers that might influence firms' business conduct toward them. Samuel's warning would aim at exactly those effects, so he leaves it out.